# Worked Example: Pricing a Claude Haiku 5.5 Workload

Claude Haiku 5.5 is, by Anthropic's description, its fastest and most cost-effective model. Anthropic points it at real-time, latency-sensitive product experiences and at sub-agent roles inside larger multi-model systems. On the Claude Platform its price has two tiers, set by prompt length. Rates are per MTok (million tokens), and the cache rates reflect a 5-minute TTL.

| Rate | Prompts ≤ 100K tokens | Prompts > 100K tokens |
|---|---|---|
| Input | $0.10 / MTok | $0.50 / MTok |
| Output | $0.50 / MTok | $2.50 / MTok |
| Cache read | $0.01 / MTok | $0.05 / MTok |
| Cache write | $0.125 / MTok | $0.625 / MTok |

**Case A: short prompts.** Take 1,000 uncached requests, each with a 20K-token prompt and 1K tokens of output. The totals are 20 MTok of input and 1 MTok of output. Input costs 20 × $0.10 = $2.00 and output costs $0.50, for a total of $2.50.

**Case B: long prompts.** Send the same totals as 100 uncached requests, each with a 200K-token prompt and 10K tokens of output. At the higher-tier rates, input costs 20 × $0.50 = $10.00 and output costs $2.50, for a total of $12.50. The token volume is unchanged, yet the bill is five times larger.

**Two adjustments, each applied separately to Case A.** Batch processing, which handles large volumes of requests asynchronously, saves 50% on the Claude Platform, so $2.50 becomes $1.25. For workloads that need to run in the US, US-only inference is available at 1.1x pricing for input and output tokens, and multiplying $2.50 by 1.1 gives $2.75.